**Cache diagnostics: production-ready? Which platforms and model IDs?**

Cache diagnostics, which explains prompt cache misses by comparing consecutive requests, is stable on two platforms: the Claude API and Claude Models on Google Cloud (Anthropic managed). These models support it:

- **Haiku:** `claude-haiku-4-5-20251001`, `claude-haiku-5-5`
- **Sonnet:** `claude-sonnet-4-6`, `claude-sonnet-5`, `claude-sonnet-5-5`, `claude-sonnet-5-6`
- **Opus:** `claude-opus-4-5-20251101`, `claude-opus-4-6`, `claude-opus-4-7`, `claude-opus-4-8`, `claude-opus-5`, `claude-opus-5-5`, `claude-opus-5-6`
- **Mythos:** `claude-mythos-preview`, `claude-mythos-5`, `claude-mythos-5-1`, `claude-mythos-5-2`
- **Fable:** `claude-fable-5`, `claude-fable-5-1`, `claude-fable-5-2`

On any of them, you opt in by including the `diagnostics` object on each request. In the Python SDK, that argument goes on `client.beta.messages.create(...)` or `client.beta.messages.stream(...)`, and the feature's status is stable despite `beta` in the method path.